A scientist who wants to ask questions about R&D data in Benchling, and trace the answers to their origin, can use Claude for this. Claude returns summaries that link to the underlying experiments, notebooks, and structured records, and it keeps to the access permissions that already exist in Benchling. The feature that makes this possible is the Benchling connector, also known as the Benchling integration.